**Must use this value** is the Config option in Claude for Government that locks a setting so lower levels can't change it. A tenant administrator uses it to turn a feature on for one directory group in every organization at once: make the one-group changes on the tenant Config page and choose **Must use this value** for the group, which stops an organization's own value from overriding it. The feature can't also be locked off for everyone else, since that lock would cover the group too. An organization can therefore still enable it for its own members.